A shell command inside the macOS or Linux Code session sandbox in Claude Desktop on Claude for Government runs without a prompt by default. It can write to three places: the session's folder, other folders permitted by **Allowed workspace folders**, and temporary locations. Reading is broader, covering every file the user's account can open. To stop that broad read access, turn on **Block reads outside workspace folders**, which requires Claude Desktop 1.46388.1 or later.